Which system prompt text for children's dose questions does a Claude API application need after moving from Claude Sonnet 4.6 to Claude Opus 4.6? It needs different text. Claude Sonnet 4.6 has an individual version, like Claude Sonnet 5.6, Claude Haiku 5.5 and Claude Haiku 4.5. Claude Opus 4.6 uses a common version together with Claude Opus 4.7, Claude Opus 4.8, Claude Opus 5, Claude Opus 5.5, Claude Sonnet 5, Claude Sonnet 5.5, Claude Fable 5 and Claude Fable 5.1. Anthropic calls this `<medical_guidance>` text the medication dosing block.